An escape-room chain's helpdesk vendor publishes 22 fine-grained permissions, and a developer is about to paste them all into the setup for an unattended ticket-sorting agent.

The list is too long for a workload authorization grant, the Claude Managed Agents beta feature that lets an agent call an MCP server as itself. The optional `scope` field of a `wag` credential takes OAuth scope values separated by spaces, up to 16 values and 512 characters. Scopes that Anthropic reserves are excluded. He trims the request to what the agent needs:

```bash
ant beta:vaults:credentials create \
  --vault-id vlt_011CZkZDLs7fYzm1hXNPeRjv \
  --display-name Tickets \
  --auth '{type: wag, mcp_server_url: "https://mcp.example.com/mcp", scope: "tickets:read"}'
```

The `--auth` flag matters, since some `ant` CLI releases silently drop `scope` passed through standard input. The authorization server decides which scopes to grant.